**Preventing unintended file changes**

Files get modified when your code acts on the values that Claude places in a tool call, for example the path to a file or the line after which to insert text. To stop changes that nobody intended, check every one of those values and leave none unexamined. Validating all inputs in this way is a core precaution when implementing the text editor tool of the Claude API.